A freelance developer named Ines works for two clients and wants one run of her Rust invoice parser to use the second client's login, without disturbing her everyday default. The `ANTHROPIC_PROFILE` environment variable in the Anthropic Rust SDK suits this, because it names the profile to use.

```sh
ANTHROPIC_PROFILE=client-b cargo run
```

When `ANTHROPIC_API_KEY` and `ANTHROPIC_AUTH_TOKEN` are both unset, the builder's `build` method searches for a credential, and the named profile is its first step. It outranks a workload identity configured by environment variables, and it outranks the active profile, where Anthropic's command-line tool `ant` saves a login by default.

If the named profile cannot be used, `build` returns `ConfigError::Credentials`, so Ines should handle that error where she calls `build`. A credential set on the builder, or an authentication header such as `x-api-key`, skips the search and the profile with it.